**Q: Is the RainFocus connector's tool list split about evenly between get_ and post_ tools?**

No, it leans heavily toward get_. The RainFocus connector's listing in the Claude marketplace shows 24 tools, of which 21 begin with get_ and only three begin with post_. These are the three:

```
post_room_store
post_sessionTime_store
post_session_store
```

Everything else on the list, such as get_attendee_load, get_rooms, and get_scheduleDataDump, carries the get_ prefix. Separately, the listing states that write actions in the connector are enabled individually by your RainFocus admin, tool by tool, so that Claude receives only the write access a given use case needs.